**Environment variable credential: creation and precondition when you run the server**

An environment variable credential lets an agent's commands call a service while the sandbox sees only a placeholder. On a self-hosted Claude Managed Agents server, you create one by following the hosted guide to adding a credential. The server accepts it only when the egress gateway, `cma-egress`, is on, and the gateway starts out off. Hosted guides call these credentials unsupported with self-hosted sandboxes, a statement that describes the hosted service rather than a server that you run.